**Connector not connected after OAuth approval (Claude Enterprise MCP tunnel)**

*Signed in, approved access, connector still not shown as connected in claude.ai. MCP server is behind a tunnel. Next step?*

Note what you observed, then find that symptom in the MCP tunnel sign-in troubleshooting entries. A working setup shows the connector as connected after sign-in and approval, so matching the symptom to an entry is how you diagnose the failure.

Do this before you rebuild anything. If the connector uses **Tunnel OAuth configuration**, the setting that holds the OAuth endpoint URLs, its values can't be changed after an Owner adds it. Correcting one means removing the connector and adding it again, and after a removal each member has to connect again.